`browser_toolset_20260801`, the browser use tool for Anthropic API accounts, builds on screenshot-and-click control, in which an agent looks at a screenshot and clicks on it. On top of that control it adds five capabilities: element references, form input, tab management, download reporting, and file upload. File upload is opt-in, so it is available only when it has been turned on.